A product designer is sketching the help screen for a gym chain's membership site. Many members may be asking for help at once, and he needs to know how a staff member gets connected to the right person's browser and what the screen must display.

In the Zoom Cobrowse SDK, Zoom's JavaScript library for letting an agent see a customer's browser live, sessions are PIN-based. The `zoom-cobrowse-sdk` skill in the Zoom plugin for Claude describes a secure 6-digit PIN that connects the customer to the agent. In the typical production flow, the customer starts the session first and the customer SDK receives a PIN. The agent joins second by entering that PIN, and the backend validates the PIN and session state. The designer therefore needs room for six digits on the member's screen under one clear label, for example "Support PIN".